**Q: Just created my first Claude Managed Agents session in Java. How do I actually tell the agent what to do?**

Send a user message, which in the beta Managed Agents API travels as an event on the session. Build a `BetaManagedAgentsUserMessageEventParams` with your text, add it to an `EventSendParams`, and pass that along with the session ID:

```java
client.beta().sessions().events().send(session.id(), EventSendParams.builder()
    .addEvent(BetaManagedAgentsUserMessageEventParams.builder()
        .addTextContent("Review the auth module")
        .build())
    .build());
```

Order matters here. Open the session's event stream before making this call, using `client.beta().sessions().events().streamStreaming(session.id())`. The stream only delivers events that occur after it opens, so sending first means any earlier events will not reach you on that stream.